**Base64 everywhere, or is there a point where I should switch?**

*Our support bot answers from one product manual all day, and a teammate insists inline base64 is the only way Claude accepts a file that isn't online.*

Your teammate is missing an option. The Files API lets you upload a PDF and afterwards refer to it by its `file_id` in a `document` content block. Choose it when the same PDF will be used repeatedly, as your manual is, or when you want to skip the overhead of base64 encoding. It also keeps request payloads small for large PDFs.

Check your platform first. Amazon Bedrock and the Google-managed Claude Models on Google Cloud accept base64 sources only, and on Microsoft Foundry `file_id` sources need a Hosted on Anthropic deployment.